**Seeing every thread in a session on Amazon Bedrock**

Priyanka builds an internal dashboard for a logistics company whose agents run on Anthropic's beta Managed Agents API for Amazon Bedrock. She has a session's identifier and wants one screen that shows all the separate strands of activity filed under it.

Those strands are session threads, and the call she needs is List Session Threads. Threads are addressed beneath the session they belong to, so the path carries the session's ID and ends at the `threads` collection:

```http
GET /anthropic/v1/sessions/{session_id}/threads
```

She replaces `{session_id}` with the ID of the session she is displaying. The method is `GET`, and no thread ID appears in the path, because the request covers the session's threads as a group. The path on Amazon Bedrock begins with `/anthropic/v1`.